In later requests, `messages` records a mixed server and client tool exchange the same way it records any other Claude API tool-use exchange. The order is fixed: the first response, holding the `server_tool_use` and client `tool_use` blocks, goes in as an `assistant` message; your `tool_result` blocks follow as a `user` message; and the next response, holding the server tool's result, goes in as another `assistant` message. Keep the whole exchange.